Claude API batch processing cuts at most 50% from standard-tier spend, and the discount is counted only on requests whose results nobody is waiting for. A chat reply that a user is watching for stays outside the calculation, however much it costs. Half of the remaining, unattended standard-tier spend is the most batching can save. The batch discount should be confirmed on Anthropic's Pricing page before the figure is computed, since pricing multipliers can change.